`user.message` rejections in a Claude Managed Agents session with async tools (beta, header `managed-agents-2026-04-01`) include these four cases, which aren't a complete list:

- 400: the request also has a `user.interrupt` or `user.define_outcome` event while the session is at `requires_action`.
- 400: the session reached its budget.
- 403 or 400: the credential was issued by Anthropic to the agent's environment or limited to one session.
- 400: the workspace doesn't allow the session's inference geography.